Kenji, a QA engineer, has been asked to verify a colleague's patch. Passing small isolated checks is not enough for him, because he wants to watch the whole workflow run on his own Mac before he signs off.

Claude Code Base Action has two kinds of local tests. Unit tests run with one command, and integration tests, which use GitHub Actions locally, run through a script:

```bash
bun test          # unit tests
./test-local.sh   # integration tests
```

The `./test-local.sh` script runs the GitHub Action workflow locally using Docker. It installs `act`, the tool the project uses for those local runs, if `act` is not present, and on macOS that step requires Homebrew. The script also requires `ANTHROPIC_API_KEY` to be set, so Kenji exports his Anthropic API key and confirms he has Homebrew before he starts.